A travel-planning app draws one row per tool call. When a user cuts in during a web search, the search row waits forever for a final result. The app is built on the TypeScript Agent SDK, and the interjection was sent with `priority: 'now'`. To deliver such a message, Claude Code v2.1.287 or later can move a WebFetch or WebSearch call to the background. The `SDKUserMessage` carrying that call's `tool_result` then has `tool_use_result` set to `{ detachedToolCall: true }`.

```typescript
const result = message.tool_use_result as { detachedToolCall?: boolean } | undefined;
if (result?.detachedToolCall) {
  console.log("moved to the background");
}
```

The call is still running, and Claude receives its result once it finishes. No second `tool_result` for that `tool_use_id` follows, so the app should mark the row as moved to the background as soon as this message arrives.